A model picker in a C# application should offer every Claude API model, and reading one page of results may not deliver that. With the Anthropic C# SDK, awaiting the list call yields a page whose `Items` property covers that page alone. To walk the full set, keep the awaited page and switch to an asynchronous loop over its `Paginate()` method.

```csharp
var page = await client.Models.List();

// One page only:
foreach (var m in page.Items) { Console.WriteLine(m); }

// Every page:
await foreach (var m in page.Paginate()) { Console.WriteLine(m); }
```

Here `client` is an `AnthropicClient`.